`calculation-standards.md`, titled "Calculation Verification Reference", is a reference file in the pitch-deck skill of the Pitch Agent plugin, published in Anthropic's GitHub repository anthropics/financial-services. It gives formulas and guidelines for verifying pre-calculated values in source data before templates are populated. The file assumes that source data already contains the calculated figures, so its formulas are there to check accuracy. Its contents run from key verification formulas through consensus methodology, rounding guidelines and a verification checklist to red flags worth investigating.